`bucket_width` sets the time bucket granularity of `GET /v1/organizations/analytics/usage_report`, the legacy Claude Enterprise token usage endpoint. It takes `1d`, which is the default, `1h` or `1m`. The `limit` parameter, with a minimum of 1, is the maximum number of buckets on a page, and its default and cap follow the width. With `1d` the default is 7 and the maximum 31. With `1h` the default is 24 and the maximum 168. With `1m` the default is 60 and the maximum 256.

```http
GET /v1/organizations/analytics/usage_report?starting_at=2026-03-01T00:00:00Z&bucket_width=1h&limit=168
```